A researcher who holds survey data on study habits and GPA may want to see what is in it before settling on an interpretation. Uploading the CSV to the Claude app, on web or desktop at claude.ai, and asking for the strongest relationships gets a grid drawn directly in the chat. Each pair of variables has its own clickable cell, and Claude points out which patterns deserve closer attention, though the researcher still has to verify them. This grid is Claude's inline, clickable correlation matrix.